**Glossary of IAM terms for Claude Models on Google Cloud (Anthropic managed)**

**`claude.googleapis.com`**: The Google Cloud service that defines the permissions for Claude Models on Google Cloud (Anthropic managed). Access control runs through Google Cloud IAM (Identity and Access Management).

**Route**: An HTTP method combined with a path, such as `POST /v1/messages`. Each route needs exactly one permission. Some routes might not be available to a given organization.

**Permission**: The right to call one or more routes. Its short form is `resource.verb`, so `messages.create` combines the resource `messages` with the verb `create`. There are 74 permissions across 118 routes, and the routes outnumber the permissions because one permission can authorize several routes.

**Read-only permission**: A permission whose verb is `get` or `list`.

**HTTP 403**: The error that Google Cloud returns when the caller lacks the permission that a route needs.

**Predefined role**: A ready-made bundle of permissions. There are three, and each contains the one before it: `roles/claude.viewer` (Claude Viewer), then `roles/claude.user` (Claude User), then `roles/claude.admin` (Claude Admin).

**Grant location**: The place where a role is assigned, which is the Google Cloud project.

**Check location**: The place where a permission is evaluated, which is either a workspace or the Anthropic organization. It differs from the grant location, so an administrator assigns a role on the project even when the permission applies to a workspace resource.

**Audit log type**: The category under which calls to a route are logged. The service has two, Data Access and Admin Activity. A route's type is Data Access unless stated otherwise for that route, and the Messages, message batches, models, files, and skills routes all use Data Access. Data Access logs have to be turned on.